**Supplier wrote "about a week" for lead time, skipped the quality clauses, gave no currency. How is that recorded?**

In the Claude for Manufacturing plugin, the `supplier-quote-request` skill has Claude record each of those gaps as a gap. "About a week" is not a lead time counted from a named event, so the supplier's words are kept and the split lead-time fields are left null. Silence on the quality clauses is recorded as `not_stated`, never as accepted. A currency that the bid does not state is null and is never assumed. All three follow from the skill's step 11 ingestion rule, "Map, never normalise", which limits the bid record to what the supplier actually stated.